Developers who want a partner that tests and iterates with them in the browser can connect their development workflows to Chrome through Claude Code. The link is provided by Claude in Chrome, Anthropic's extension. A second capability of the same extension is background operation: once a workflow has been started, it gets finished while the person concentrates on something else.